A new hire on a content team has been asked to announce the same product update to colleagues, to an executive buyer and to a large public audience. He worries that three different drafts will look inconsistent. The Brand Voice plugin for Claude Cowork, built by Tribe AI, expects them to differ. In its enforcement model, tone is HOW the brand speaks in a given moment, and it consists of formality, energy and technical depth. Tone adapts to context the way a person adjusts when talking to a friend, to a CEO or to a large audience. So his note to colleagues can be casual, and the version for the executive can drop technical detail in favor of outcomes. The fixed part across all three drafts is voice, the brand's personality, values and identity.